`CMA_verify_with_outcome_grader.ipynb` builds a grade-and-revise loop with Outcomes on Claude Managed Agents and belongs to the anthropics/claude-cookbooks repository. A writer drafts a cited research brief. A stateless grader then fetches every URL and checks every quote against a rubric, and its feedback drives revisions until the brief passes. The notebook covers `user.define_outcome`, the `span.outcome_evaluation_*` events, and how to write a rubric the grader can act on.